**A marina app can't look up the file it just stored**

A marina-management app sends berth maps to a self-hosted Claude Managed Agents server. The upload succeeds, but the next request, which reads the map's metadata to show it on screen, comes back with a `400` error.

The Files API on a self-hosted server is in preview and depends on one beta, `self-hosted-files-2026-12-09`. The app attached it to the upload only. The server returns `400` for any request that uploads, lists, reads, downloads or uses a file without it, so the metadata call needs it too. With cURL, the beta goes in a header:

```
anthropic-beta: self-hosted-files-2026-12-09
```

Nothing else about the upload code needs attention, because clients upload files as they do on the hosted service and add this beta. It belongs only on requests to the self-hosted server, since the hosted service refuses it.